### All the places session totals show up

*We poll events in one service and stream in another. Which of them can see cumulative usage for a Claude Managed Agents session?*

Both can. The `session.usage` event, which holds the cumulative totals, appears in the events list (`GET /v1/sessions/{id}/events`) and in the session stream (`GET /v1/sessions/{id}/events/stream`). A third source needs no events at all: the `usage` field on the session object holds the same totals.

One place lacks it. In a multiagent session, the streams of child threads do not carry `session.usage`. If your streaming service attaches to a child thread's own stream, it should take session totals from the session stream, the events list or the session object.